A community choir's rehearsal-notes summarizer reads an identity token from a file that a script writes once at deploy time. The first login to the Claude API works. The renewal fails with a `401`, although the configuration is unchanged.

The summarizer uses Workload Identity Federation on Claude Platform, sending that JWT (the assertion) to `POST /v1/oauth/token` for a short-lived Anthropic token. An assertion that carries a `jti` claim can be exchanged only once. A refresh that rereads an unrotated token resends the same JWT, as does a retry loop, and the second exchange fails.

The response says only `Authentication failed`. Confirmation is in the Claude Console's authentication history, where such attempts show the reason `jti_reused`. The fix is to mint a fresh assertion for each exchange, so the file must hold a new JWT before every renewal.